The workspace and channel lists of the Claude Tag API (beta, Claude Enterprise only) leave out two kinds of item that aren't set up, and each kind is handled differently in an audit. A Slack channel that isn't set up stores no settings and follows its workspace. An Enterprise Grid workspace that isn't set up is also missing from the lists, and the place to check it is claude.ai.